# Frequently asked questions: repairing or replacing a Claude Compliance API key

The Claude Compliance API accepts two kinds of credential, the Compliance Access Key (`sk-ant-api01-...`) and the Admin API key (`sk-ant-admin01-...`). These answers cover what can be repaired and what has to be replaced.

**Someone switched our key off. Can it come back?**
Yes, provided it was only disabled. The 401 text `API key has been deactivated.` covers both disabling and deletion, and deletion is permanent, so a deleted key needs a newly created successor.

**Where is the switch?**
For a Compliance Access Key, open **API** under **Organization settings** in claude.ai (`claude.ai/admin-settings/api-access`). For a Console Admin API key, use the Admin keys page of the Claude Console (`platform.claude.com/keys/admin-keys`). When the parent organization is enrolled in Centralized Management, a key that works across all organizations is re-enabled by a parent organization owner at `admin.claude.com/api-keys`.

**Can we look up the secret again?**
No. The full secret is displayed a single time. If requests fail with `API key is invalid.`, check the string your client transmits against the copy saved at creation, because truncation or alteration during storage produces this message. A faulty saved copy means creating another key.

**Do these keys run out?**
A Console Admin API key can pass its expiration date, after which it returns `API key has expired.` and you create a new one. Compliance Access Keys are issued without such a date.

**Can we add one more scope to an existing Compliance Access Key?**
No. Its scopes are fixed at creation, and the only way to gain a scope is a new key that includes it.